Appending a summary to the end of the old history is a mistake that the Claude API answers with a 400. With on-demand compaction (beta header `compact-2026-09-04`), the summarized messages, and only those, are to be removed, so that the `compaction` block opens `messages`. It may stand alone as an `assistant` message or be the first piece of content inside the first `user` or `assistant` message. When summarized messages still sit before it, the error reported is `compaction_block_misplaced`.